# Decision guide: where to spend effort in an accessibility audit

This guide follows the advice in accessibility-review, the skill in Anthropic's Design plugin that audits a design or page against the WCAG 2.1 AA accessibility standard.

**If you are choosing a first check,** begin with contrast and keyboard. The skill says these two catch the most common and impactful issues. Insufficient color contrast heads its list of eight common issues, and no keyboard access to interactive elements is third.

**If an automated scan is all you have run,** keep testing. The skill puts the scan's coverage at about 30% of issues and makes it only the first of five steps. The remaining four are keyboard-only navigation, screen reader testing with VoiceOver and NVDA, color contrast verification, and a zoom to 200% to see whether the layout breaks.

**If you need more to look for,** use the other six common issues: missing form labels, missing alt text on meaningful images, focus traps in modals, missing ARIA landmarks, auto-playing media without controls, and time limits without extension options.

**If there are more findings than time,** rank them by impact. Issues that block users come first, and polish comes later.

**If the skill's audit is finished,** treat it as a starting point. The skill's tip reads: "My audit is a great start, but manual testing with VoiceOver/NVDA catches things I can't." It recommends testing with real assistive technology for that reason.